Reviewing code in context is the purpose behind two methods used by one Claude Code plugin: parsing code into an abstract syntax tree (AST parsing, which captures the code's structure as a tree) and drawing on codegraph relationships, the links among pieces of code. The Claude marketplace listing credits these methods for the plugin's "context-aware analysis". The plugin in question is CodeRabbit, which supplies AI-powered code review.